A university research group has just received a replacement OAuth token for its MCP server, valid for longer than the previous one. Lena, the graduate student who maintains the group's infrastructure, asks whether swapping the token is enough or whether the end date needs attention too.

It does need attention. In the Anthropic Terraform provider's `anthropic_beta_vault_credential` resource, `auth.mcp_oauth.expires_at` states when `access_token_wo`, the write-only access token, expires. The value is written in RFC 3339 format and must be in the future. When Lena changes `access_token_wo`, she has to set `expires_at` to the new token's expiry as well, or the new token keeps the old expiry. She edits three lines together: the token, its expiry, and `access_token_wo_version`, the number whose change sends the new token to the API.

```terraform
mcp_oauth = {
  access_token_wo         = "replacement_token"
  access_token_wo_version = 3
  expires_at              = "2031-01-15T12:00:00Z"
  mcp_server_url          = "https://example-server.modelcontextprotocol.io/sse"
}
```